Dmitri in finance needs to split the cost of Claude Code among departments. His company is on Claude for Teams, and he needs to know how many tokens each developer consumed and roughly what that cost. The dashboard at claude.ai/analytics/claude-code gave him active users and accepted lines, which do not answer the question.

On Team and Enterprise plans, there are two routes to per-user token counts and cost estimates for Claude Code. The organization can configure OpenTelemetry export. Alternatively, it can export the spend report from the organization's analytics settings. That report lists token usage and estimated usage-credit spend, broken down per user and per model. The spend report suits Dmitri, because he can map each user to a department and add up the rows. The spend figures in the report are estimates.